Lena's notification script ends with a friendly `echo "alert sent"` and passes along whatever exit code her messaging tool returns. She maintains a lab's simulation code through Claude Desktop SSH remote sessions, and she is about to have the script run each time Claude finishes responding on the lab's server.

Both habits need to go first. In an SSH remote session, the Claude Code engine runs on the host and can run her script as a hook, a command tied to an event such as `Stop`. A `Stop` hook's output and exit code can keep the turn going, so a script meant only to announce that Claude is done could prolong the work instead. An alert script should print nothing and exit with code 0. Lena removes the `echo` line, silences the messaging tool's output, and makes `exit 0` the last line.